**The User profiles page and customer-billed requests**

User profiles is the Claude Console page (`https://platform.claude.com/customers/user-profiles`) where the operator of an OAuth app sees usage for its profiles. Under Linked billing, a beta feature of the Claude API, a request billed to the customer adds to **Requests** and **Tokens** but adds nothing to **Your spend**. The page updates about once an hour, and an individual request can take a few hours to appear.